**`inputResponses` in MCP SEP-2322**

`inputResponses` is the request parameter in which a Model Context Protocol client returns answers to a server's `inputRequests`, as defined in SEP-2322 (Multi Round-Trip Requests, created 2026-02-03). Each entry reuses the key that the server gave the matching request. In the SEP's examples, an accepted elicitation (a server's request for information from the user) is answered with `"action": "accept"` and a `content` object that fits the server's `requestedSchema`. Protocol changes made after the SEP became Final appear only in the current specification and its changelog.

```json
"inputResponses": {
  "resolution": {
    "action": "accept",
    "content": { "resolution": "Duplicate" }
  }
}
```